**Q: My boss wants to know which peer looks cheap, and a colleague wants to know which one runs leanest. Would Anthropic's comps-analysis skill use the same metrics for both?**

It would use different ones. The skill, from the market-researcher plugin in the financial-services repository, has a decision framework that starts with "What question am I answering?" For "Which company is undervalued?" it focuses on EV/Revenue, EV/EBITDA, P/E and Market Cap (EV being Enterprise Value), and it skips operational details and growth metrics. For "Which company is most efficient?" the focus moves to Gross Margin, EBITDA Margin, FCF (free cash flow) Margin and Asset Turnover, which is Revenue/Assets, while size metrics and absolute dollar amounts are skipped.